Choosing **Set up Claude Platform** takes a person from the Linked billing approval page (Claude API, beta) to the Claude Console, where they create an organization, and then brings them back to the approval. The option is offered when the signed-in Claude account belongs to no Claude Platform organization. One step remains after that: until the new organization has billing set up, requests billed to it get the error `user_profile_not_billable`.